More than roughly 10 entities in the compliance tracker is the point at which Claude is told to offer a dashboard, and a request from the user triggers the offer at any size. The proposed view has a sortable table of entities with columns for jurisdiction, filing type and next due date, plus tallies by good-standing state and by filing status: overdue, due soon, filed and unknown. The rule is part of the entity-compliance skill in the corporate-legal plugin of `anthropics/claude-for-legal`.